Whether you already know an Agent Skill's ID decides which Claude Python SDK call fits. Without an ID, you need a survey of what the workspace offers, both Skills pre-built by Anthropic and custom ones you uploaded, and that survey comes from `client.skills.list()`. Once the ID is known and the goal is that Skill's display name, newest version ID or creation time, use `client.skills.retrieve(skill_id=...)`:

```python
client = anthropic.Anthropic()
skill = client.skills.retrieve(skill_id="skill_01AbCdEfGhIjKlMnOpQrStUv")
print(f"Skill: {skill.display_name}")
print(f"Latest version: {skill.latest_version_id}")
print(f"Created: {skill.created_at}")
```